Classification, interactions with custom APIs, and industry-specific data interpretation are domain-specific actions where Anthropic says a customized model can excel compared to more general models. The mechanism it gives is the encoding of company and domain knowledge. Anthropic listed this benefit, under the label "Better results on specialized tasks," on July 10, 2024, when it announced fine-tuning for Claude 3 Haiku in Amazon Bedrock.